# Code review: a new tunnel inventory job

**Submitted change:** a newly written job that lists the organization's MCP tunnels.

```bash
curl "https://api.anthropic.com/v1/organizations/tunnels?limit=5000" \
    -H 'anthropic-version: 2026-10-21' \
    -H 'anthropic-beta: mcp-tunnels-2026-05-19' \
    -H "Authorization: Bearer $ANTHROPIC_API_KEY"
```

**Blocking: wrong endpoint for new code.** `GET /v1/organizations/tunnels` is the Anthropic Admin API's List Tunnels endpoint. It does list the organization's tunnels, but it is deprecated and will be removed when its migration window closes. The `mcp-tunnels-2026-05-19` header and the `org:manage_tunnels` scope are the arrangement under which existing integrations continue to work during that window. This job is new, so please target `/v1/tunnels` on the Claude API, set `anthropic-beta: mcp-tunnels-2026-06-22`, and authenticate with a WIF token carrying `workspace:manage_tunnels`.

The notes below describe the deprecated endpoint as the submitted code calls it.

**Page size is out of range.** On this endpoint `limit` has a minimum of 1 and a maximum of 1000, so 5000 exceeds what it accepts. Without the parameter, a page holds at most 20 tunnels.

**Archived tunnels are missing.** An inventory meant to cover archived tunnels needs `include_archived=true`, since the endpoint excludes them by default.

**Errors are not examined.** Besides the Claude API's general HTTP errors, this endpoint can answer with HTTP 403 and the code `sandbox_egress_restricted`. That code is the value of `error.details.error_code` in the response body, so the job has to parse the body to log it.